To count as an Anthropic source whose plugins keep their `allowed-tools` pre-approvals under managed-only permission rules, an official marketplace must be registered from Anthropic's GitHub organization with neither a `ref` nor a `path` field. Plugins built into Claude Code are spared too, and so, in cloud sessions, are synced plugins that claude.ai labels official. These conditions apply in Claude Code v2.1.284 or later and describe one of the exceptions to `allowManagedPermissionRulesOnly`.